**Q: New to Claude Tag. Where do I actually type my question, and where does the reply show up?**

Both happen in Slack. Write your prompt as an ordinary Slack message that mentions `@Claude`, and post it in the channel where the question came up. Claude then searches the docs connected to that channel or the channel's history. While it works, it posts progress in the thread under your message, and the final answer lands in that same thread. For example:

```text
@Claude find the latest pricing deck and post where it lives.
```

Searching docs in Google Drive, Notion or Confluence depends on the channel having a connection to them.